**Skipping CLAUDE.md files for yourself only in Claude Code**

You may want Claude Code to ignore another team's CLAUDE.md instructions without changing anything for your teammates. Put the `claudeMdExcludes` setting in the local settings file, `.claude/settings.local.json`, as in this example:

```json
{
  "claudeMdExcludes": [
    "**/packages/web/**"
  ]
}
```

Writing this file manually means the gitignore entry is your responsibility. The automatic addition to your global gitignore happens when Claude Code itself saves a setting to the file.